The risks scan of the business-pulse skill, in Anthropic's Small Business plugin, includes four checks on payments and paperwork. Failed or pending PayPal, Square or Stripe payments are flagged when over 200 in the business's currency. A new Stripe or PayPal dispute opened in the reporting window is always a watch-list item. A sent DocuSign envelope is flagged once unsigned for more than 3 days, and missing receipts are flagged when Expensify shows 5 or more expenses without receipts in the window.